**I'm debugging and need to see exactly what Claude Code sends to the API and what comes back. We already collect OpenTelemetry logs. Is there a switch for that?**

There is an environment variable for it, `OTEL_LOG_RAW_API_BODIES`, which Claude Code 2.1.111 added. It makes Claude Code emit full API request and response bodies as OpenTelemetry log events, and debugging is its stated purpose. Both directions are covered, so the log events carry the body of the request as well as the body of the response.